# Gate A and Gate B compared

At Step 6 of the `k12-check-for-understanding` skill in Anthropic's `anthropics/k12-teacher-skills` repository, Claude reads `references/verification.md` in full and runs two gates on every item. This happens after the student handout and teacher guide are written and before the teacher sees either one. Below, the stem is the question text and a distractor is an intended wrong choice.

| | Gate A | Gate B |
|---|---|---|
| Question asked | Is exactly one answer defensible? | Does each distractor's intended error produce that choice? |
| Unit of work | Every choice, distractors included | Every row of the interpretation guide |
| First action | Write one line with the strongest case that the choice is correct | Compute the stem's actual quantities |
| Evidence used | Only what the stem and its figure state | The numbers as written, not as intended |
| Working tool | Scratch file `/tmp/verify_notes.md` | A few lines of `python3 -c` |

The skill describes Gate B as the reverse of Gate A. Gate A counts how many choices keep a surviving case, and it fails silently when a choice is dismissed as "wrong because it isn't the key." Gate B starts from a student's mistake and follows it forward. Its concern is a distractor that no described reasoning reaches, which sends the intended student to another choice with no guide row prepared for that student.

The quantities Gate B computes include first differences, ratios column by column, totals and plotted coordinates. Computing them matters because a stem usually holds an unintended property alongside the chosen one.

Both gates share the same consequence. A failing item is fixed and the files are rewritten before delivery, and none of the checking is narrated to the teacher.